A finance analyst is asked to estimate how much staff time goes into checking security alerts that turn out to be false alarms, and he looks for a published example from a very large company. The Kai case study on claude.com provides one. Kai is a cybersecurity startup that runs Claude as the analysis layer of its autonomous defense platform.

For one Global 1000 company, the case study reports, Kai processed 2.5 million Software Composition Analysis (SCA) findings from 5,000 container images in under an hour. It eliminated 99.5% of them as false positives, and the true findings were auto-remediated. The triage work that Kai absorbed saved roughly 3 million engineering and security hours annually. The analyst should note that these numbers describe a single customer and that the hours figure is approximate.